MCP tunnels, released on May 19, 2026, let developers on the Claude Platform connect to MCP servers located in their own private network. The feature's status at release was research preview. It shipped on the same day that self-hosted sandboxes became available for Claude Managed Agents, but the two answer different questions: self-hosted sandboxes concern where tool execution runs, while MCP tunnels concern reaching a privately networked MCP server.